**Q: Setting up a self-hosted Managed Agents worker on Google Cloud. Is it fine for tool calls to run right alongside the worker process?**

Only if they can't reach what the worker authenticates with. In Claude Managed Agents sessions with async tools (beta), the agent's scripts make tool calls, and a script can act with any credential those calls can use. When that includes a self-hosted worker's Google Cloud credentials, the script can confirm its own call, which defeats the confirmation you meant a person to give. The same holds for a worker's AWS credentials.

Run tool calls somewhere that has no access to two things: the worker's cloud credentials and the cloud metadata server. Check both when you decide where the calls execute.